A developer at a travel startup has built a research agent that drafts city guides. It keeps citing low-quality blogs, pulls in enormous pages, and returns search results suited to the wrong country. Her first idea was to write her own search wrapper.

Claude Managed Agents (in beta, with the `managed-agents-2026-04-01` header) already has settings for these three problems. The built-in toolset, `agent_toolset_20260401`, takes a `configs` array with one entry per tool. The `web_search` and `web_fetch` entries accept domain lists, a cap on fetched content, and a search location. Domain lists control which sites the web tools can reach, the cap limits how much content a fetch brings in, and the location localizes search results.

These settings matter on the Claude API and Claude Platform on AWS. On Amazon Bedrock, the web fetch and web search tools are not available.